**Claude Code render sites supported by two apps**

Not every spot a Claude Code mod draws into through `ui.render` reaches all three apps. The Terminal and the Desktop app, without VS Code, render the sites `PromptHint` and `SessionMode`. The Terminal and VS Code's Focus view share a different site, which works on v2.1.326 or later of Claude Code or the extension; its `e.component` value is `AgentRow`.